**If the safety flag is false on a claude-for-manufacturing downtime record, can I skip the explanation field?**

No. The `safety_reason` field is required when `safety_flagged` is set, and the downtime record contract gives wording for the false case as well. When the flag is false, the field reads "none of the safety triggers shown". Otherwise it states which trigger applies, together with its evidence. The triggers are those in the part titled "What counts as a safety implication" of the SKILL.md for `breakdown-diagnosis`, the skill that emits the record. The contract's worked example, a spindle failure, shows the false case:

```yaml
safety_flagged: false
safety_reason: "none of the safety triggers shown"
```